**Q: I figured I should put my sub-agents on the biggest model available to be safe. Is that what the Agent SDK workshop suggests?**

The advice runs the other way. Anthropic's Agent SDK workshop (anthropics/agent-sdk-workshop, Python) recommends `"haiku"` as the usual value for a sub-agent's `model` field, on the grounds that it is fast and cheap. You set it in the sub-agent's `AgentDefinition`, as the workshop's translator example does:

```python
model="haiku",
```

Moving up to sonnet or opus is reserved for one case: the sub-agent's task needs heavy reasoning. Begin with `"haiku"` for each specialist you add to the shared library, and change the field only for those whose work meets that condition.